Breaking work into well-defined chunks was once a requirement for handing anything to an agent at Rakuten, according to Yusuke Kaji, its General Manager of AI for Business. By July 2026 he was passing along whole tasks and running several in parallel. Mid-run self-correction made sign-off feasible for the first time, and what he delegated moved from the task to the decision. The model behind that change was Claude Fable 5.